The top-level `evaluated_permission` string records the result of the permission check for one tool call in a Claude Managed Agents session. Its value is `"allow"`, `"ask"` or `"deny"`. Three event types carry it: `agent.tool_use`, `agent.mcp_tool_use` and `agent.custom_tool_use`. The field is not tied to the `auto` policy; calls governed by `always_allow` or `always_ask` report it as well. One exception applies: some `agent.custom_tool_use` events come without it, so code that reads custom tool events cannot assume that it is present.